News that the latest Anthropic SDK defaults to API version `2026-10-21` worries the maintainer of a bird-sighting summarizer. Her Python code reaches Claude on Amazon Bedrock through Boto3 alone, and she wonders whether anything changes for it.

Nothing changes, because the Anthropic SDK's default doesn't apply to `InvokeModel` requests made through an AWS SDK such as Boto3. With Boto3's `bedrock-runtime` client, she sets the version herself, as `anthropic_version` in the JSON body alongside `max_tokens` and `messages`. The model ID stays out of the body and goes in the `modelId` argument:

```python
import boto3
import json

bedrock = boto3.client(service_name="bedrock-runtime")
body = json.dumps(
    {
        "max_tokens": 256,
        "messages": [{"role": "user", "content": "Summarize today's sightings."}],
        "anthropic_version": "bedrock-2023-05-31",
    }
)

response = bedrock.invoke_model(
    body=body, modelId="global.anthropic.claude-opus-5-6"
)
```

Claude Opus 5.6, used here, is a Covered Model whose data retention requirement must be met before calling it.